**Scopes on a Compliance Access Key, by endpoint**

Scopes determine which Claude Compliance API directory and settings endpoints a Compliance Access Key can call.

| Scope | Endpoints |
| --- | --- |
| `read:compliance_user_data` | Users, user preferences (beta), group members |
| `read:compliance_org_data` | The remaining directory and settings endpoints |

Because a directory enumeration touches endpoints in both rows, create a key meant for that job with both scopes.